**Our finance lead wants to know whether a conversation summary from the Claude API is a one-time charge or a recurring one. And does it count toward rate limits?**

It's a one-time charge for each summary, and it does count. With on-demand compaction (beta, header `compact-2026-09-04`), your app sends a request with `"compaction": {"type": "summarize"}`, and Claude returns a signed `compaction` block holding the summary. That summarization call is billed and rate-limited the same way as any other request. You'll find it in the response's `usage.iterations` as the `compaction` entry.

Afterward you send the block back at the start of `messages` on later turns, and doing so adds no compaction cost. One caution for budgeting: a summarization call that ends without producing a summary is still billed and still reported in `usage.iterations`.